Minor units, such as cents, are how the Claude Enterprise Spend Limits API and the Usage and Cost Analytics API express money. Every monetary value on the two APIs is a decimal string in those units. A spend limit returned with `"amount": "75000"` and `"currency": "USD"` is therefore 75,000 cents, or $750.00. The rule covers fields such as `amount` and `period_to_date_spend` on spend limits and `cost.amount` on cost rows, so parse each string into a number before doing arithmetic with it.